**Choosing a cell color or keeping the terminal's default**

Each cell in a Claude Code mod's terminal grid carries a color and a background color, and either a specific shade or the terminal's own default may be wanted. A specific shade is a hexadecimal 24-bit RGB number, so a red block can use `0xc62828`. To leave the choice to the terminal, the mod goes one past the top of the RGB range and writes `0x01000000`. Both kinds of value appear in the packed cells of the `Raster` element.

```javascript
// A red block on the terminal's default background
['█'.codePointAt(0), 0xc62828, 0x01000000]
```